**Q: Does Global Relay archive Claude? If so, just chat text?**

Yes, and more than chat text. Global Relay uses the Claude Compliance API to capture Claude Enterprise conversations, files, artifacts, and projects in a compliant archive. That archive supports eDiscovery (electronic discovery of records), supervision, and retention requirements under regulations such as SEC Rule 17a-4 and FINRA rules.

The Compliance API is the interface that security and compliance platforms use to access Claude data. This integration concerns Claude Enterprise; for Claude Platform, the API doesn't provide conversation content (prompts and model responses). To get started, have the Primary Owner enable the Compliance API from Organization settings > API, create an access key, and follow the Global Relay setup guide.